While cleaning up his Claude for Government tenant, Omar finds two domain entries he wants gone. One is a misspelled domain he claimed last week and never verified. The other is a verified domain from a program the agency has since closed. He sees a way to drop the first but can't find one for the second.

The two are handled differently. A claim that has not been verified can be taken back by a tenant administrator directly: on the Identity and access page, Omar clicks **Withdraw** next to the misspelled entry. A domain that has already been verified is removed by contacting Anthropic. So Omar withdraws the typo himself and sends Anthropic a request about the closed program's domain.